**Q: Nobody has touched our Config page in Claude for Government lately, yet there's now a warning beside our telemetry URL and another beside a workspace folder. Did our values get rejected?**

No. Release 2026.12.02.1 added these warnings to the **Config** page, and they appear on values saved earlier as well as on new ones. A value that triggers a warning still saves. There are two triggers:

- A **Telemetry endpoint** that ends in `/v1/logs`, `/v1/metrics`, or `/v1/traces`.
- An **Allowed workspace folders** entry that doesn't start with `~`, `/`, a drive letter, or a folder variable such as `%OneDrive%`.

Compare the end of your telemetry URL and the start of your folder entry with those patterns to see which rule each one meets.